**A busy conversation that never gets stored again**

Consider an agent that recreates its Claude API message thread (beta) every few minutes with `fallbacks` included, after an earlier create request fell back. Each attempt might be handed to the fallback model without the requested model being tried. The API stores no such turn, and each answer starts a roughly one-hour window over, so full uploads can go on. A fallback on a request without `thread` opens the same window. The mechanism is sticky routing; it doesn't apply under zero data retention or customer-managed encryption keys.